**Q: I run Claude Code headless with `--mcp-config`, and one MCP server never shows up. How do I find out why?**

Claude Code 2.1.219 (July 24, 2026) added several diagnostics for this. In headless runs with stream-json output, the init event gained `mcp_server_errors`, which lists the `--mcp-config` entries that config validation skipped. Terminal runs print a startup warning for skipped entries.

For a server that fails to connect, the release made `claude mcp list` and `/mcp` show the HTTP status and error text:

```
claude mcp list
```

It also added a warning for MCP config values that contain hidden leading or trailing whitespace, so check for that warning as well.